**Q: Click accuracy with Claude computer use is poor on everything, with no pattern. What is the first thing to check?**

Check the resolution of the screenshots you send. For accuracy that is poor across the board, Anthropic's "Best practices for computer and browser use with Claude" (May 13, 2026; Claude 4.6 family and Opus 4.7) lists these likely causes: screenshots above the API limits, 4K+ sources with extreme compression ratios, or a resolution so low that critical detail is lost.

Anthropic suggests pre-downscaling all screenshots to fit the limits and trying 1280x720 as a baseline. If that is too lossy, switch to `compute_max_api_fit`, which picks the largest permitted size at the source's aspect ratio:

```python
import math

# 1568 for 4.6 family, 2576 for Opus 4.7
MAX_LONG_EDGE = 1568

# 1.15MP for 4.6 family, 3.75MP for Opus 4.7
MAX_PIXELS = 1_150_000

def compute_max_api_fit(native_w: int, native_h: int) -> tuple[int, int]:
    """Compute the largest resolution that fits API limits while preserving aspect ratio."""
    aspect = native_w / native_h
    h_from_pixels = math.sqrt(MAX_PIXELS / aspect)
    w_from_pixels = h_from_pixels * aspect

    if native_w >= native_h:
        w = min(w_from_pixels, MAX_LONG_EDGE)
        h = w / aspect
    else:
        h = min(h_from_pixels, MAX_LONG_EDGE)
        w = h * aspect

    w = min(w, native_w)
    h = min(h, native_h)
    return int(w), int(h)
```